A news publisher is freezing its content system for a week, and a developer wants Claude in Slack kept out of it. The plan is to remove the stored login now and restore it next Monday.

There is no restore step. The login is a credential in a Claude Tag Bundle, which holds secrets for outside services, and deleting one with the Claude Tag API (beta, for Claude Enterprise organizations only) is permanent. Bringing the access back means adding the credential again, which takes the publisher's own copy of the secret. The API can't supply that copy, because none of its responses contain the secret. Before deleting, the developer should confirm that the username and password are saved somewhere the team controls, such as its secrets manager, so that Monday's request can include them.